Beta status and a shared access route link two Claude features on the `bedrock-runtime` endpoint of Amazon Bedrock. One is Resumable Messages. The other is compaction on demand, which is limited to supported models and is requested with the `compact-2026-09-04` beta; a team that calls the Converse API has to switch APIs to use it. The API through which Bedrock offers both betas is InvokeModel.